Priyanka, a site reliability engineer at a travel startup, added an extra beta header value to one stored credential some time ago. The API has since stopped accepting that value, and she wants to fix the configuration without rebuilding the credential.

The setting is the optional `betas` list of the `anthropic_beta_vault_credential` resource in the Anthropic Terraform provider. It holds values sent in the `anthropic-beta` header, in addition to `managed-agents-2026-04-01`, which is always sent, and in addition to the provider's own `betas`. Priyanka therefore does not need to add `managed-agents-2026-04-01` to the list herself.

Changing only this list updates the resource in place, so the credential is not destroyed. When the API stops accepting a value, the fix is to correct the list and then run:

```
terraform apply -refresh=false
```